# How to assemble text blocks from a resumed Claude stream in Python

When a turn paused under the Resumable Messages beta (`resumption-2026-10-08`) is resumed with streaming, the client has two jobs with different rules: building the blocks it keeps, and printing text for the user. This function takes the parsed JSON events of a single response and handles text blocks only.

```python
def read_response(events, paused_output_was_shown):
    blocks = {}  # new for every response
    for event in events:
        kind = event["type"]
        if kind == "content_block_start":
            if event["content_block"]["type"] == "text":
                blocks[event["index"]] = {"type": "text", "text": ""}
        elif kind == "content_block_delta":
            if event["delta"]["type"] == "text_delta":
                text = event["delta"]["text"]
                blocks[event["index"]]["text"] += text
                if not (event.get("replayed") and paused_output_was_shown):
                    print(text, end="")
        elif kind == "content_block_stop" and event.get("incomplete"):
            blocks.pop(event["index"], None)
    return [blocks[i] for i in sorted(blocks)]
```

1. **Call it once per response.** Indexes restart at 0 in each response of the turn, so a shared dictionary would mix unrelated blocks.
2. **Append every delta.** The resuming stream restarts the interrupted block from its beginning. A delta with `"replayed": true` repeats what the paused response returned, and the rebuilt block needs it.
3. **Print selectively.** A replayed delta is skipped only if the user already saw that output. Deltas with `"replayed": false` are new and always print.
4. **Drop the interrupted block.** `"incomplete": true` on `content_block_stop` removes it from the result.

The non-streaming counterpart of that dropped block is the `incomplete_content` list, filled at `max_tokens` or the server timeout with an item such as `incomplete_text` that shows the block from its start. It is empty for a stop between blocks. It only informs: ignoring it when resuming is fine, and sending its items in `messages` is not allowed.